Nobody at a regional newspaper group has a named contact at Anthropic. Its archive-search tool runs on Claude Models on Google Cloud (Google managed), its ad-copy checker runs on Amazon Bedrock, and the developer can't work out whom to ask about approval-only safeguards for either.

Enterprise Frontier Safeguards (EFS) has a separate access route for each. For the ad-copy checker on Amazon Bedrock, access comes through AWS. For the archive tool on Claude Models on Google Cloud (Google managed), it comes through the company's Anthropic account team. Lacking one, the newspaper group contacts the Anthropic sales team at https://claude.com/contact-sales.

One question belongs ahead of both conversations: does the company have a Business Associate Agreement (BAA) with Anthropic? If it does, EFS is not currently available on Amazon Bedrock or on Claude Models on Google Cloud (Google managed).